**Q: What Compliance API scopes exist for an Enterprise Admin API key, and is picking one enough to make it work?**

There are four:

- `read:compliance_activities` reads the Activity Feed.
- `read:compliance_user_data` reads records such as chats, files and session transcripts.
- `delete:compliance_user_data` deletes content such as chats, files and projects.
- `read:compliance_org_data` reads records such as organization metadata and effective settings.

Selecting a scope is not sufficient by itself. All four function only while the Compliance API is on, so check that first if a key that holds the right scope isn't working.